Finding records and metrics in a Richpanel helpdesk from Claude relies on eleven tools. Conversations are reached with `get_conversation`, `list_conversations`, `search_conversations_by_customer` and `list_ai_closure_candidates`. Customers, users and teams are looked up with `get_customer_by_email_or_phone`, `get_user`, `list_users` and `list_teams`, and tags with `list_tags`. Analytics uses `get_available_metrics` and `query_analytics`. All eleven are part of the Richpanel AI connector listed in the Claude marketplace.